AWS Agents for DevSecOps is a plugin listed in the Claude marketplace. It brings the capabilities of two AWS agents that a user already has, AWS Ops Agent and AWS Security Agent, into Claude Code. The user reaches both agents through conversational prompts and does not need to leave the editor to do so.